**Does a rejected Claude Tag credential request leave something behind?**

*My script tried to add a credential to a Bundle and one field got rejected. Do I need to hunt down a half-created credential and delete it before retrying?*

There's nothing to clean up. Adding a credential through the Claude Tag API (in beta, for Claude Enterprise organizations only) is all or nothing: when the API refuses even one field of a `POST /credentials` request, it saves no part of it.

Suppose `allowed_hosts` and `auth` are fine but `display_name` is blank. The valid fields aren't kept, and the Bundle gains no credential. Correct the refused field and resend the whole request, including the secret in `auth`, since that wasn't stored either.